**Q: How do I get Claude to start a task by voice?**

Start voice mode in a chat and say what you need. Those are the steps Anthropic gives in its Claude changelog entry of December 11, 2026, which introduced giving Claude tasks in voice mode as a beta. What you ask for can be a task such as making a presentation, writing a document, or updating a spreadsheet. Once you have said it, you can keep talking while Claude works. Claude tells you about the results during the conversation, and you open the finished work in the same chat. The beta is on the Pro, Max, Ultra, and Team plans.